Experimentation may be the way to decide how many comments a forum should put in each moderation prompt it sends to the Claude API. The forum's developers could try smaller and larger groups of comments and compare the outcomes. Larger groups can cost less, though quality might slip slightly. The quantity being tuned here is the batch size: the count of messages that Claude assesses together in batch content moderation.